**Where do `maxRetries` and `timeout` go: client or request?**

*Anthropic TypeScript SDK. Should they sit next to `model` and `messages`?*

No. Put them in the constructor for client-wide defaults, or in the second argument of a call to override them once. `timeout` is in milliseconds and limits each attempt; `maxRetries: 0` disables retries.

```typescript
import Anthropic from "@anthropic-ai/sdk";

const client = new Anthropic({ maxRetries: 0, timeout: 60 * 1000 });

await client.messages.create(
  {
    max_tokens: 1024,
    messages: [{ role: "user", content: "Hello, Claude" }],
    model: "claude-opus-5-6"
  },
  { maxRetries: 5, timeout: 120 * 1000 }
);
```

Watch for one side effect: any `timeout` value, in either place, turns off the SDK's long-request check. That check otherwise throws an `AnthropicError` for a non-streaming Messages request with `max_tokens` above 21,333.